**Q: Our marketing team keeps sending me landing pages and asking "can we say this?" Is there anything in Anthropic's legal plugins for that?**

Yes. The product-legal plugin (Product Counsel) in Anthropic's claude-for-legal GitHub repository includes a skill called marketing-claims-review. It reviews marketing copy, such as landing pages, emails, ads and taglines, for claims that need substantiation, reframing or cutting. The skill is meant to trigger on requests phrased like "review this marketing copy", "check these claims", "can we say this" or "is this puffery or a problem", and also when someone pastes marketing content. As with every output of the product-legal plugin, the result is a draft for attorney review rather than a legal conclusion.